**Fetch once, reuse in every subagent**

One `tools/list` request per server is enough for an orchestrator and all of its subagents when the Model Context Protocol (MCP) has no sessions. The parent agent caches what it retrieved, and the subagents it spawns take over those cached lists without paying for further calls. The count then grows with the number of servers only, no longer with subagents times servers. SEP-2567, created on 2026-03-11, states this reduced cost as `O(servers)`.